An interactive fiction app written in Rust sometimes gets a refusal where it expected the next scene. Its developer wants such requests tried on a second model, and looks in the crate for a client-side layer that would do so automatically.

No such layer exists in the Claude API Rust SDK (the `anthropic` crate, in beta): it has no refusal fallback middleware. The replacement is server-side `fallbacks`. On a platform that lacks server-side `fallbacks`, the application retries on the fallback model itself. A refusal shows up in the reply's stop reason, which tells the code when to retry:

```rust
use anthropic::types::messages::StopReason;

match message.stop_reason {
    Some(StopReason::Refusal) => {
        eprintln!("Refused: {:?}", message.stop_details);
        // send the request again on the fallback model
    }
    _ => println!("{}", message.text()),
}
```

Here `message` is the reply from `client.messages().create(...)`.